`/bug` is the command for reporting issues directly from within Claude Code, Anthropic's agentic coding tool. It is one of two reporting routes named in the Claude Code README. The other is to file a GitHub issue in the anthropics/claude-code repository, at https://github.com/anthropics/claude-code/issues. Anthropic says in the README that it welcomes feedback.

```
/bug
```